An order-entry bot has one catch-all handler: any tool call with unusable arguments gets an error reply on the next turn. Its developer adds a strict tool and sees a streamed call whose block never closes, with the input cut short. She is about to route it through the same handler.

That handler follows the pattern for fine-grained tool streaming on the Claude API: wrap unparseable input under the key `INVALID_JSON` and return it in a `tool_result` with `is_error` set to `true`. The pattern does not cover a strict tool call whose block stays open. Such a call is left out of the next request, so she neither sends the open block back nor answers it with the wrapper.

A strict tool's block can stay open even with `eager_input_streaming` on, so her code should run the tool only when the stop reason is `tool_use`.